# Briefing: checks on agent work in three Claude Managed Agents cookbooks

Three notebooks among the Claude Managed Agents cookbooks, Anthropic's tutorials for its hosted agent runtime, put a check from outside the agent into the workflow. In two of them the check is a person, and in the third it is the developer's own code.

**Fraud review.** `CMA_with_mongodb_atlas.ipynb` builds an end-to-end, human-in-the-loop fraud-review agent. MongoDB Atlas serves as its system of record and audit backbone. The same notebook offers four retrieval patterns as building blocks that can be lifted out and reused: vector, full-text, hybrid and graph.

**Incident response.** `sre_incident_responder.ipynb` places Managed Agents on the on-call path. A pager alert starts a session, and the agent investigates and opens a pull request. It then pauses for human approval before merging. The reader wires up the alert webhook, attaches a Skill and custom tools, and reviews the full run in the Console.

**Pull request review.** `CMA_review_pull_requests.ipynb` finds, proves and fixes the bugs in a pull request. Every step has its own agent, equipped with only the built-in tools that the step needs. Both versions of the code are mounted as session resources, and each session is capped with a budget. Proof of a bug goes through a custom tool, which the developer's code answers with a clean test run. An Agent SDK version exists as `pr_review_crew.ipynb`, and the full app is in the `pr-review-crew` folder of the `anthropics/claude-quickstarts` repository.